**Q: Planning next year's roadmap. Has Anthropic committed in writing to how long each Claude model stays around, or is it guesswork?**

There's no need to guess. Anthropic records its retirement commitments on the "Model deprecations" page of the Claude Platform docs (https://platform.claude.com/docs/en/about-claude/model-deprecations), and the page covers every Claude model. Each model's lifecycle status appears there too, so one visit shows both where a model stands today and what has been promised about its retirement. As an illustration of such a commitment, Claude Sonnet 5 (`claude-sonnet-5`), released June 30, 2026, will be retired no sooner than June 30, 2027. Read that wording carefully: it sets the earliest possible date and doesn't announce a shutdown day.